**Which JWT library option turns on `nonce` checking for Claude ID tokens?**

Don't look for one: in Sign in with Claude (currently in beta, so behavior can change), your app compares `nonce` itself. The `nonce` is a random value that your back end creates for each sign-in, stores with the browser session and sends in the authorization URL. After the library has verified the ID token's signature, read the token's `nonce` claim and reject the token unless it equals the stored value. In this Python snippet, `claims` holds the verified claims and `stored` holds the values saved at the start:

```python
if claims.get("nonce") != stored["nonce"]:
    raise ValueError("nonce does not match")
```

The token must also pass the `iss`, `aud` and `exp` checks.